**Q: I'm new to administering Claude Code. Could someone show me the config for rerunning our policy program every five minutes, and giving up on it after five seconds?**

Both values go inside the `policyHelper` object, which tells Claude Code about the executable that computes its managed settings. Times are in milliseconds, so five minutes is `300000`. Put this in `managed-settings.json`:

```json
{
  "policyHelper": {
    "path": "/usr/local/bin/claude-policy",
    "refreshIntervalMs": 300000
  }
}
```

To add the 5-second limit, include `timeoutMs`:

```json
{
  "policyHelper": {
    "path": "/usr/local/bin/claude-policy",
    "timeoutMs": 5000,
    "refreshIntervalMs": 300000
  }
}
```

The same timeout applies to the startup run and to each background refresh.